**Q: I assume that if I enter settings that clash with each other, the employment-legal customize command will point it out. True?**

True. One guardrail in the `customize` skill of the employment-legal plugin, in Anthropic's anthropics/claude-for-legal repository, tells Claude to flag the tension whenever a change would leave the practice profile internally inconsistent. The skill gives two examples. The first is California in the jurisdictional footprint, the list of places where employees work, paired with an aggressive non-compete posture. The second is an overall risk posture of aggressive paired with a rule that "every termination goes to outside counsel". If an edit made through `/employment-legal:customize` would create a combination like either of these, Claude's instruction is to call the conflict out.